`SKILL.md`, the top-level file of a custom Agent Skill on the Claude API, has to keep the same `name` across versions. When you create a new version of an existing Skill, the `name` in that upload's YAML frontmatter must match the name the Skill already has. A new version can update the Skill's files, but it is not a way to rename the Skill.